**Questions and Answers: Retrieving Calls and Messages with RingCentral Phone in Claude**

*What can a user look at through RingCentral Phone?*
According to the plugin's listing on the Claude marketplace, a user can catch up on missed calls, search SMS conversations, and review voicemail and message details. Call recordings or AI notes can be checked too, and the user can look up contacts and see user presence. The listing says all of this happens without jumping between tools.

*How does a user ask for this information?*
With natural questions. Three examples are given in the listing: "Who called me yesterday?", "Find my texts with Alex," and "Do I have any unread voicemails?" One concerns calls, one concerns SMS, and one concerns voicemail.

*Where do the answers come from?*
RingCentral Phone can retrieve the relevant information from the user's RingCentral account.

*Which tools relate to call logs and call records?*
The tool list names `list_user_call_log` and `platform_read_user_call_record`.

*Are there tools for recordings?*
Yes. Both `platform_read_call_recording` and `platform_read_call_recording_content` are listed, and checking call recordings is one of the activities that the listing describes.

*What about message records?*
`list_message_store_records` is the tool with that name. Together with the two call log and call record tools and the two recording tools above, it makes up a set of five RingCentral Phone tools for call logs, call recordings and message records.